**Q: How does my Linux app find out that a command arrived over the Zoom Video SDK command channel, and how do I know whether the channel connected?**

Two methods of `IZoomVideoSDKDelegate`, the C++ event callback interface of the Zoom Video SDK for Linux, cover the command channel. The Linux API reference in the partner-built Zoom plugin declares `onCommandReceived` with two arguments: the sending user as `IZoomVideoSDKUser* sender` and the command as `const zchar_t* strCmd`. The connection outcome comes through `onCommandChannelConnectResult`, whose single argument is `bool isSuccess`. Neither callback is passed the `IZoomVideoSDKCmdChannel` object, which `IZoomVideoSDK` returns from `getCmdChannel()`.

```cpp
virtual void onCommandReceived(IZoomVideoSDKUser* sender, const zchar_t* strCmd) = 0;
virtual void onCommandChannelConnectResult(bool isSuccess) = 0;
```